Semgrep's core SAST engine, the code analysis engine at the center of the cybersecurity company's product, is fast, transparent and source-based, according to Anthropic's case study of Semgrep. The case study gives those three properties as the reason a Model Context Protocol (MCP) server makes it possible for large language models (LLMs) to dynamically call Semgrep as a tool. Semgrep's open-source MCP tool applies this so that AI assistants like Claude can scan generated code for vulnerabilities before they deliver it.